**Go/no-go review for a Claude Opus 4.8 procurement agent**

The release lead asks these questions before the agent's Messages API traffic switches to Claude Opus 5.6 on the Claude API. A "no" on a blocking question holds the release.

**Blocking: does the capacity plan work without Priority Tier?** The company holds a Priority Tier commitment. Customers with a commitment who move from Claude Opus 4.8, 4.7, 4.6, 4.5 or 4.1 need to plan their Claude Opus 5.6 capacity without it.

**Blocking: does the code survive a response with no text?** The agent delivers its final answer through a tool. Any application in which the model answers through a tool must handle textless responses, whichever model it started on.

**Blocking: has the tool loop been checked?** The agent uses both server tools and client tools. That combination calls for a check of the tool loop in every migration to Claude Opus 5.6.

**Blocking: did the build run in a development environment?** Changing only the model ID can turn requests that work on Claude Opus 4.8 into 400 errors on Claude Opus 5.6. Testing in development comes before any production switch, from every starting model.

**Blocking: is the traffic shift staged?** This agent carries heavy traffic, and on the Claude API heavy traffic should move to Claude Opus 5.6 gradually.

**Not blocking: has anyone tried task budgets?** Task budgets are a beta feature for agentic work. The migration checklist suggests trying them when the starting model is Claude Opus 4.8, 4.7, 4.6, 4.5 or 4.1. The team treats this as an experiment rather than a gate.